**Q: Trying to keep everything on Haiku. Where can `claude-haiku-4-5-20251001` go in an advisor setup?**

Only in the executor slot. The advisor tool (beta) lets an executor model, set in the Messages API request's top-level `model`, consult an advisor model named in the tool definition. Claude Haiku 4.5 works as an executor, but no executor supports it as the advisor, and that includes Claude Haiku 4.5 itself.

An all-Haiku pairing is still possible, because Claude Haiku 5.5 advises some executors, Haiku 4.5 among them:

```json
{
  "model": "claude-haiku-4-5-20251001",
  "tools": [
    {
      "type": "advisor_20260301",
      "name": "advisor",
      "model": "claude-haiku-5-5"
    }
  ]
}
```

Putting Haiku 4.5 in the tool's `model` field instead produces a `400 invalid_request_error` that names the pair.